A game developer named Marcus has an asset build and several helper agents running in the background. One helper is working on a feature that was just cut, and he asks Claude to halt it without ending the session.

Claude Code does this with the built-in `TaskStop` tool, which stops a running background task by ID. It also accepts an agent-team teammate or a named background agent, identified by agent ID or by name, so Marcus can simply give the helper's name if it has one. A wrong ID still yields something useful. When no task matches the ID, the error lists the running background agents by ID and description, including agents that another agent spawned. The right target can be picked from that list.